**Tool Reference: The Optilogic Plugin for Claude**

The Optilogic plugin links Claude to the Optilogic platform. Its Claude Marketplace tagline is "AI-driven supply chain design and decision intelligence," and the platform is described as covering both tactical decisions in an existing supply chain and the design of a future one. The listing names 24 tools, sorted here into five groups by their names.

| Group | Count | Tools |
|---|---|---|
| Agents | 5 | `list_agents`, `start_agent_session`, `prompt_agent`, `get_agent_response`, `end_agent_session` |
| Artifacts | 3 | `list_artifacts`, `read_artifact`, `save_artifacts` |
| Files and folders | 8 | `list_files`, `read_file`, `copy_file`, `move_file`, `delete_file`, `share_file`, `delete_folder`, `share_folder` |
| Databases | 4 | `create_database`, `list_databases`, `list_database_templates`, `rename_database` |
| Account and teams | 4 | `get_account`, `list_teams`, `list_team_members`, `switch_team` |

Files and folders form the largest group. Six of its tools name files, while two name folders, namely `delete_folder` and `share_folder`. The verbs "delete" and "share" therefore each appear in a file version and a folder version.

Among the agent tools, two refer to sessions: `start_agent_session` and `end_agent_session`. In the artifact group, `read_artifact` is singular, whereas `list_artifacts` and `save_artifacts` are plural.

One of the four database tools, `list_database_templates`, refers to templates, and the other three are named for creating, listing and renaming databases. Three of the account and team tools mention teams, and `get_account` is the only one named for the account.